A travel-booking agent checks its conversation length after every response from Claude and asks for a summary as soon as the history gets large. Most of these requests succeed. The ones that fail all happen right after Claude asked to run a flight search.

The agent is using on-demand compaction, the beta Claude API feature (header `compact-2026-09-04`) in which `"compaction": {"type": "summarize"}` produces a summary block. The API rejects a compaction request when the last `assistant` turn ends in a tool call whose results haven't been sent.

The order of operations has to change. When Claude's latest turn finishes with a tool call, the agent runs the flight search and sends that turn's tool results first. The compaction request comes afterward. A size check that fires in the middle of a tool exchange should therefore be postponed until the results are in.